Whether Fable use goes further between December 21, 2026 and January 3, 2027 depends on the Claude plan. A Pro subscriber or the holder of a standard seat sees no change, since Fable there draws on usage credits, which sit outside the offer. Max and Ultra subscribers, along with premium seat holders on Team and seat-based Enterprise plans, have their Fable use counted at half. The offer behind that split is the Holiday 2026 usage promotion.